**Question:** I'm fairly new to Claude plugins, and a colleague mentioned something from Vendr in the marketplace. What does it actually give me?

**Answer:** Your colleague most likely means Vendr Software Pricing Tools, a plugin listed in the Claude marketplace on claude.com. It supplies Model Context Protocol (MCP) tools for Vendr software pricing insights. According to its marketplace description, you can use those tools to get three kinds of data: price estimates, company information and product catalog data. The listing page for Vendr Software Pricing Tools includes an "Add to Claude" link, which opens in a new tab.